`Authorization`, `anthropic-version` and `content-type` are the three headers in Anthropic's example `curl` request to the Claude Messages API using `ant` CLI credentials. `Authorization` holds `Bearer` plus the access token, `anthropic-version` is set to `2026-10-21`, and `content-type` is `application/json`. The request goes to `https://api.anthropic.com/v1/messages`.

```bash
curl https://api.anthropic.com/v1/messages \
  -H "Authorization: Bearer $(ant auth print-credentials --access-token)" \
  -H "anthropic-version: 2026-10-21" \
  -H "content-type: application/json" \
  -d '{
    "model": "claude-opus-5-6",
    "max_tokens": 256,
    "messages": [{"role": "user", "content": "hi"}]
  }'
```